**A Claude pane that stays blank**

An empty pane in Claude for Outlook is a reason to check which Outlook you are running against the supported versions. An older browser engine for add-ins can be the cause, and the clients that can use one are the perpetual or volume-licensed editions of Outlook 2016 and Outlook 2019. Switching to Outlook on the web is one way out. Moving to a current Microsoft 365 subscription version of Outlook is the other.